The gotchas file for canva-creator, a skill in Anthropic's small-business plugin, says that Canva does not return an error when an autofill image field receives a bad value. It lists four kinds: an empty string, a file path, a URL, and a stale or invalid `asset_id`. Canva instead silently renders the template's default placeholder graphic, for example a generic landscape with clouds and hills. The design looks "finished", but its hero image is stock art and not the business owner's product photo.